# Decision guide: in-process or split panes for a Claude Code agent team

Claude Code's experimental agent teams feature (turned on with `CLAUDE_CODE_EXPERIMENTAL_AGENT_TEAMS=1`) runs several teammate sessions under one lead session. It offers two ways to display the teammates.

| | In-process | Split panes |
| :- | :- | :- |
| Where teammates run | All inside your main terminal | One pane per teammate |
| Terminal needed | Any | tmux or iTerm2; on Windows, Claude Code and tmux inside WSL |
| Talking to a teammate | Select with up/down arrows in the agent panel, press Enter to view, type to message | Switch to its pane |

**Pick in-process** when your terminal has neither tmux nor iTerm2, or when looking at one teammate at a time is enough.

**Pick split panes** when you want to watch everyone's output simultaneously.

If you choose panes, two more questions settle the setup:

1. *Which operating system?* `tmux` traditionally works best on macOS and has known limitations on certain operating systems. Starting it as `tmux -CC` from iTerm2 is the suggested entrypoint.
2. *Do you set usage tags with `/tags`?* Then use tmux, which includes `tmux -CC` in iTerm2. Teammates in iTerm2 panes without tmux produce usage that isn't tagged.

**Still undecided?** Test a mode for a single session from inside tmux or iTerm2:

```bash
claude --teammate-mode auto
```

With `auto`, teammates get split panes inside tmux or iTerm2 and run in-process in other terminals. The `--teammate-mode` flag is experimental and is missing from `claude --help`. The lasting equivalent is the `teammateMode` setting.